**The `hooks` key in a Claude Code plugin manifest**

`hooks` is the key in a Claude Code plugin's manifest, `.claude-plugin/plugin.json`, that declares the plugin's hooks. It accepts three forms: a path to a `.json` file, an inline hooks object shaped like the `hooks` value in `settings.json`, or an array that mixes file paths and inline objects. If the plugin also has a `hooks/hooks.json` file, Claude Code merges the declared hooks with the ones in that file. The simplest form points at one file:

```json
{
  "hooks": "./config/extra-hooks.json"
}
```